**Inherited a Python service that talks to Claude, and I see no key anywhere in the code, just `Anthropic()`. Where do I swap out the legacy workspace key?**

Check two places, since an integration usually reads its key from one of them: the `ANTHROPIC_API_KEY` environment variable or a secrets manager entry. The Python SDK handles both:

```python
client = Anthropic()  # reads ANTHROPIC_API_KEY
# client = Anthropic(api_key=key_from_your_secrets_manager)
```

A bare `Anthropic()` points to the environment variable, so put your new personal or service account key there, or in the secrets manager entry if that is what feeds it. If the new key is scoped to the organization, Claude API requests must also send the `anthropic-workspace-id` header. Keep the key out of source control.